**Q: Do I have to quit and relaunch Claude Code just to switch models? That seems clunky.**

No relaunch is needed. The easiest way to change models in Claude Code is the `/model` command, which you type straight into the session you already have open:

```
/model
```

An interactive menu of models appears, you pick the one you want, and the change applies immediately. This works whether your session is running in the "Code" tab of Claude Desktop or in a terminal. If you want to confirm the switch afterwards, `/status` shows which model Claude Code is currently using.